# How to connect a self-hosted Claude Managed Agents server on Kubernetes to HashiCorp Vault

These steps make HashiCorp Vault the store for a self-hosted Claude Managed Agents server's vault credentials, with the server logging in through its Kubernetes service account. On Kubernetes, the settings file is the `server.config` value of the server Helm chart, which you edit in your values file.

1. **Prepare a Vault role.** Bind it to the server's service account. Its name goes in `secret_store.kubernetes.role`, which this login method requires.

2. **Add the settings.**

   ```yaml
   secret_store:
     type: hashicorp_vault
     prefix: cma/
     address: https://vault.example.com
     kubernetes:
       role: cma-server
   ```

   `address` is required and must be the Vault server's `https://` URL. `prefix` is required too. It opens the name of each secret that the server creates, and for `hashicorp_vault` its last character must be `/`.

3. **Compare the defaults with your setup.** Override any that differ:
   - `secret_store.mount` is `secret`, the path of the KV version 2 secrets engine.
   - `secret_store.kubernetes.mount_path` is `kubernetes`, where Vault mounts this login method.
   - `secret_store.kubernetes.service_account_token_file` is `/var/run/secrets/kubernetes.io/serviceaccount/token`, the token that the server presents at every login.

4. **Add optional settings if they apply.** On Vault Enterprise, `secret_store.namespace` names the namespace that contains both the mount and the login method. `secret_store.ca_cert_file` points to a PEM file with the certificate authority that signed Vault's certificate.

5. **Remove other login methods.** The server takes exactly one of `token_file`, `kubernetes` and `approle`. If the file still has `secret_store.token_file`, the path of a token that a process such as Vault Agent keeps current, delete it.

6. **Apply the change.** Run `helm upgrade` from the installed release's archive with every values file and `--set` value now in use, restart the servers, and check the rollout status.